**Q: I assume each new incident channel needs someone to run the claude-tag-oncall setup again. Is that right?**

No, incident channels need no re-run. In the claude-tag-oncall plugin, a team says "@Claude set up oncall" or "@Claude get ready for incidents" in its oncall / monitoring channel, the standing Slack channel where its alerts land. That runs the `oncall-init` skill, which writes the team's section of the oncall memory, kept in the workspace's shared notes that Claude Tag rereads at the start of every conversation. Other teams do the same from their own monitoring channels, and the runs add up in one oncall memory. Short-lived incident channels then pick up that memory through the `incident-init` skill.